**I just installed the Firecrawl plugin in Claude Code and I'm pretty new to all this. Is there some login step before I can start scraping?**

Yes. After installing the Firecrawl plugin, run this command in Claude Code:

```
/mcp
```

That lets you sign in to Firecrawl in your browser. The sign-in comes first in the plugin's setup instructions, and after it you can start using the Firecrawl commands: `/firecrawl:scrape` for one page, `/firecrawl:crawl` for an entire website, `/firecrawl:search` for web searches, `/firecrawl:map` to discover a site's URLs, and `/firecrawl:agent` to describe the data you need and let Firecrawl's AI agent gather it.